Tomás maintains a weather-data scraper on a Linux server with little physical RAM and plenty of empty disk. The Claude Code install keeps getting killed for lack of memory, and he would rather not resize the machine today. Swap space suits his case: it uses disk as overflow memory, which lets the install complete even when physical RAM is low. These four commands create a 2 GB swap file and enable it:

```bash
sudo fallocate -l 2G /swapfile
sudo chmod 600 /swapfile
sudo mkswap /swapfile
sudo swapon /swapfile
```

With swap active, he retries the Claude Code installation:

```bash
curl -fsSL https://claude.ai/install.sh | bash
```

Swap gets the install through, while the stated requirement for Claude Code remains at least 4 GB of RAM.